Preparing slides for a design review, a research associate wants to title one "Top ten tightest binders" and colour each manufacturability number red or green.

The Binder Gauntlet guide, in Anthropic's anthropics/life-sciences repository, explains why the numbers from a design run do not support that slide. Interface scores measure a structure predictor's confidence in a modelled interface. Developability numbers are descriptors shown against reference proteins, with no pass or fail where the literature gives no threshold. A good report therefore does not call any design a binder and does not rank designs by "affinity".

The associate can label the interface scores as predictor confidence and show each developability descriptor next to the reference proteins. The final part of the validation dossier, `dossier.md`, lists what was not assessed, which marks the limits of what the slides can claim.